Jun, a product designer, had chosen Latest in Claude Desktop. One Monday the option for making that choice is gone from his app, and his version number hasn't moved. His company, on a Team plan, deployed a Claude Desktop policy over the weekend that had nothing to do with updates.

The policy is still the cause. On Team or Enterprise plans, administrators control Claude Desktop through system policy keys, and setting any policy key hides the Release channel setting. The device then follows the Stable channel. A key such as `effortLevel` or `isLocalDevMcpEnabled` has this effect just as an update key does.

Jun's app isn't rolled back. A device already on Latest keeps its version until a newer Stable version comes out. Administrators planning a first policy rollout can tell users on Latest to expect both the hidden setting and the wait.